Someone who asks Claude for "remediation status", mentions the "gap tracker", or asks "what gaps are open" is making the kind of request that one skill in the Regulatory Counsel plugin (`regulatory-legal`, from Anthropic's claude-for-legal repository) was written to handle. Closing a tracked gap and risk-accepting one belong to the same skill, through an optional argument that names the gap:

```
/gaps --close GAP-ID
/gaps --accept GAP-ID
```

The first form closes the gap and the second risk-accepts it. The skill behind both is `gaps`.